**Claude Code 2.1.309 in Claude Desktop**

Claude Code version 2.1.309 was the build bundled with two consecutive Claude Desktop releases in late October 2026. It shipped inside Claude Desktop v4.29.0, released on 2026-10-27, and again inside v4.4212.0, released on 2026-10-29. Updating the desktop app from the first of these releases to the second therefore left the bundled Claude Code version number unchanged.